**Q: What's "Inspector Core"?**

Inspector Core is the shared-code layer of MCP Inspector V2, the redesigned inspector for the Model Context Protocol (MCP). It is a new architecture that provides common MCP and protocol interfaces for all Inspector front-ends: the browser-based Web Inspector UI, the CLI Inspector on the command line, and the TUI Inspector, which is a terminal UI. Its purpose is to maximize code reuse across those three implementations. Inspector Core belongs to the `modelcontextprotocol/inspector` repository, falls within the scope of the Inspector V2 Working Group, and consumes the MCP TypeScript SDK.